Counter mode of the `/ip-legal:takedown` skill, in the ip-legal plugin of Anthropic's claude-for-legal repository, drafts a DMCA §512(g)(3) counter-notice and ends with a reviewer-facing closing note. The note appears in chat only. It reads: "This is a draft counter-notice for attorney review, not a counter ready to send. Sending it is a sworn statement and consents to federal court jurisdiction in the claimant's district. A licensed attorney reviews before submission. Do not send this unreviewed."